**`ant beta:sessions:resources list` (CLI)**

`ant beta:sessions:resources list` is the command-line way to list the resources of a Claude Managed Agents (beta) session, including mounted GitHub repositories. It corresponds to the REST call `GET /v1/sessions/{session_id}/resources`. Each listed resource has an `id`, the value needed to update it, for instance when rotating a repository's authorization token.

```
ant beta:sessions:resources list
```